**Getting a new reconnect link in Slack**

A private reply with a fresh link could arrive, from December 1, 2026, for a Slack user who pressed Reconnect Claude account after the original link had expired. The release note said this could happen, without promising it every time. It concerned the "Your Claude connection expired" message of Claude Tag and was listed under Claude Code version 2.1.334.